A user of a Claude Code plugin typed `max_size: large` by mistake. The plugin's author, a freelance web developer, would rather keep the script running than have one typo halt it.

Anthropic's plugin-dev toolkit shows this kind of recovery in the complete parsing example of its plugin-settings skill. After reading fields from the `.claude/my-plugin.local.md` settings file, the script checks two of them. A bad value produces a warning on stderr, through `>&2`, and the field returns to its default. The script does not exit:

```bash
if [[ "$ENABLED" != "true" ]] && [[ "$ENABLED" != "false" ]]; then
  echo "⚠️  Invalid enabled value, using default" >&2
  ENABLED=true
fi

if ! [[ "$MAX_SIZE" =~ ^[0-9]+$ ]]; then
  echo "⚠️  Invalid max_size, using default" >&2
  MAX_SIZE=1000000
fi
```

The pattern `^[0-9]+$` accepts digits only, so `large` fails it and the script proceeds with 1000000.